With a terminal open and no wish to write a program, Gabriel, an IT administrator, wants a quick answer on whether the `main` branch of a public GitHub plugin marketplace would load into claude.ai.

One curl command to the Validate Plugin Marketplace Repository endpoint does it:

```bash
curl https://api.anthropic.com/v1/organizations/plugin_marketplaces/validate_repository \
    -H 'Content-Type: application/json' \
    -H 'anthropic-version: 2026-10-21' \
    -H "Authorization: Bearer $ANTHROPIC_API_KEY" \
    -d '{
          "repository_url": "https://github.com/example-org/example-marketplace",
          "ref": "main"
        }'
```

Gabriel replaces `repository_url` with his repository's address, and `ref` names the branch whose tip is validated. The `ANTHROPIC_API_KEY` variable must hold an Admin API key with the `read:plugins` or `write:plugins` scope. The response is a JSON report with a `valid` field, and the marketplace is neither connected nor stored.

The command works only for Claude Enterprise organizations, because the Plugins API is not available to Claude Platform (Claude Console) organizations or to organizations with HIPAA readiness enabled.